**Case narrative: one California firm's backlog**

A California personal injury (PI) firm described in Anthropic's EvenUp case study juggled 1,500+ active cases, with 250 in litigation at any given time. Its entire demand-writing function ran through a single person, and a 45-day backlog slowed every case behind it.

The firm adopted EvenUp, a platform in which Claude models read, extract and reason while EvenUp supplies PI data, domain expertise and proactive automated workflows. The case study reports that firms on the platform had resolved more than 200,000 cases and secured more than $10 billion in damages for injury victims.

EvenUp's drafting product, AI Drafts, prepares the record before writing anything. It sorts each document by type, for example billing statement, clinical note or intake form. It attaches a source-page citation to every fact, merges duplicates, and settles the whole record once. EvenUp works this way because no later step would notice two parts of the system disagreeing about the same fact, and an adjuster needs only one contradiction to discount an entire demand.

After adoption, the California firm cleared its 45-day backlog. Demands that had taken a month came to take about ten minutes, and attorney review moved 75% faster. The firm said that speed had not come at the cost of quality. It also began using AI Drafts after filing suit to sharpen arguments into mediation briefs, which helped settle a traumatic brain injury case well into six figures. In one early slip-and-fall case, the first offer came back 10x higher than expected.